A finance analyst reviewing an engineering budget is puzzled that a company's testing workload could multiply many times over while headcount barely moves. Anthropic offers a documented case. In a September 14, 2026 article, Sachin Malhotra reported a 25x increase in continuous integration (CI) jobs at Anthropic over a six month period. He attributes it to several things together: code was being written faster, review of pull requests (PRs) was accelerating, and the number of tests across the codebase grew 10x, while only a nominal number of engineers were added. An analyst trying to multiply these factors should not expect them to line up neatly. Malhotra points out that not every test runs on every PR at Anthropic, because a test selection service chooses which tests run on each change.